**Making a skill's Python script reproducible**

Reproducibility for a self-contained Python script in an Agent Skill, one that lists its dependencies in a PEP 723 comment block, can be tightened at three levels. To bound a library's version, write a range like `"beautifulsoup4>=4.12,<5"`, which is PEP 508 syntax. To limit the interpreter version, set `requires-python`. For full reproducibility, generate a lockfile, and the uv command for that is:

```bash
uv lock --script
```